To keep using QuickBooks in Claude, some users have a migration step to take: they should connect Intuit QuickBooks. The instruction appears in the Intuit QuickBooks listing on claude.com and applies to people who use the offering labeled "[Retiring] Intuit QuickBooks", which the listing states will be deprecated in January.